**`CLAUDE_CODE_SUBPROCESS_ENV_SCRUB` and filesystem isolation in Claude Code**

Setting the `CLAUDE_CODE_SUBPROCESS_ENV_SCRUB` environment variable has a side effect on Linux and WSL2: it can turn off the whole list of credential locations that Claude Code's Bash sandbox hides from sandboxed shell commands by default. Disabling the sandbox's filesystem isolation can have the same effect. The list covers locations such as `~/.ssh` and `~/.aws`, applies on macOS, Linux, and WSL2, and requires Claude Code v2.1.341 or later.